**Q: What am I vouching for about originality when I sign the Claude for Legal contributor agreement?**

Two representations appear in section 5, Original Creation, of the Claude for Legal Individual Contributor License Agreement v2.2. First, you represent that each of your Contributions is your own original creation; submissions on behalf of others are handled by section 7. Second, you represent that your submissions include complete details of any third-party license or other restriction associated with any part of your Contributions. Related patents and trademarks are named as examples, and the list is not limited to them. This disclosure covers restrictions of which you are personally aware.